`/v1/skills` is the path of the Skills API, the set of endpoints on the Claude API through which developers create and upload custom Agent Skills. A custom Skill is one you write yourself, as opposed to Anthropic's pre-built document Skills. After the upload, a request uses it the way it uses a pre-built one, by listing its `type` and `skill_id` in `container.skills` and including the code execution tool.